**From a one-off task to a tested Skill**

A task solved once through ordinary prompting can become reusable instructions. The developer first finishes the job with no Skill, then picks out the context worth reusing and asks the assisting instance, Claude A, to write it up as a Skill. The draft is trimmed of excess, and its content is organized better. A fresh instance carrying the Skill, Claude B, next tries related tasks, and whatever the developer observes drives further revisions. That sequence is the seven-step process for creating a new Agent Skill with Claude.